**Sixteen agents at a time**

Sixteen is the default ceiling on agents running simultaneously in a Claude Code dynamic workflow, a script that can orchestrate dozens to hundreds of subagents per run. The cap keeps local resource use bounded. You may see a lower number if fewer CPUs are available to Claude Code, for example inside a container with limited CPU. To raise or lower the ceiling on Claude Code v2.1.269 or later, choose any number between 1 and 256 and set it as `CLAUDE_CODE_WORKFLOW_MAX_CONCURRENT_AGENTS`.